# Pre-flight checklist before editing `slack` on a Claude Tag channel

In Anthropic's Terraform provider, the `slack` argument of `anthropic_beta_claude_tag_slack_channel` holds Slack's own workspace and channel IDs. Editing it replaces the resource, and two channels are affected. The Claude Tag API is in beta and limited to Claude Enterprise organizations.

**The channel being left**

- [ ] Everyone accepts that the apply removes it from Claude Tag permanently.
- [ ] Someone has opened it in claude.ai and recorded configuration that Terraform doesn't show, such as its list of plugins. The new channel won't receive that configuration.
- [ ] Transcripts that must be kept are exported, because sessions and memory don't carry over. Transcripts identify the channel by its agent ID.

**The channel being adopted**

- [ ] You know whether it's already set up in Claude Tag. If it is, the apply behaves like any first apply and clears whichever of `enabled`, `instructions`, `model`, `environment_id` and `guest_policy` the block omits. Cleared values can't be recovered.

**The schedule**

- [ ] Three separate applies are planned. The first sets `deletion_protection = false`, with `enabled = false` added when Claude is on in the old channel. The second changes `slack`. The third sets `deletion_protection = true` and the `enabled` value that the new channel needs.
- [ ] The first two are not merged. The provider reads `deletion_protection` from state, so a single apply can't lift protection and also remove the channel.
- [ ] People in the new channel know about the gap. When the first apply set `enabled = false`, Claude is off there between the second and third applies.